**Why two runs of an MCP Inspector scenario are comparable**

Repeating a load scenario in the MCP Inspector gives a comparable run, because chance plays no part in the proportion of steps. A scenario whose three steps are weighted 7, 2 and 1 starts precisely that many calls of each kind in every 10, and it interleaves them. The selection method behind this exact mix in `--load-scenario` is smooth weighted round-robin.